Late on a Friday, a backend developer types `/clear` in a Code session in Claude Desktop, closes the laptop, and restarts the app on Monday. Only then does she realize that the cleared messages held Claude's explanation of a tricky database migration. Her usual precaution, copying conversations into a text file first, was skipped this time.

Undo clear fits this case. Claude Desktop v19.9903.0 (2026-12-10) added Undo clear and Redo clear to Code sessions. They were introduced to bring back messages from before a `/clear`, and they work also after a restart.

The developer opens the same Code session and chooses Undo clear to get the earlier messages back, even though the app was restarted in between. Redo clear is its counterpart in the same session.